The address on a subscriber's payment method does more than appear on the invoice. On web-purchased Claude Pro, Max, and Ultra plans, Anthropic takes it as the billing address, and the billing address is what tax is calculated from. A subscriber who wants to know which location determined the tax on a Claude invoice should therefore look at the payment method's address.